**I've used plenty of automation tools, and I don't like clicking "approve" blindly. I figured a beginner webinar on Cowork would skip permission prompts altogether. Does it?**

It doesn't skip them. Anthropic's webinar "Building your first workflow with Cowork" has a topic titled "Permissions, demystified". That part covers what Cowork is asking for when it requests a permission, and what a user should look for before approving the request. The topic sits alongside the session's other listed subjects: Cowork basics, a live build of a personal weekly digest, and scheduling that digest. Although Anthropic pitches the webinar at brand new users, permission requests are one of its four listed topics, and the 45-minute session ends with Q&A.